**Email Agent Demo: license and support**

Anthropic's Email Agent Demo, a demonstration email client powered by Claude and the Claude Code SDK, is sample code released under the MIT License and provided as-is. Problems with the demo itself are reported through GitHub Issues on the `anthropics/sdk-demos` repository, at github.com/anthropics/sdk-demos/issues. Questions about the API go to Anthropic Support at support.anthropic.com.